# How to Get an Interview Kit from Anthropic's human-resources Plugin

The human-resources plugin in Anthropic's GitHub repository anthropics/knowledge-work-plugins includes a skill named interview-prep. The plugin is designed primarily for Cowork, Anthropic's agentic desktop application, and it also works in Claude Code.

**Step 1: Install the plugin.**

```bash
claude plugin marketplace add anthropics/knowledge-work-plugins
claude plugin install human-resources@knowledge-work-plugins
```

**Step 2: Make a request that triggers the skill.** The description of interview-prep names these trigger phrases:

- "interview plan for"
- "interview questions for"
- "how should we interview"
- "scorecard for"

The skill also applies more generally, whenever the user is preparing to interview candidates.

**Step 3: Know what a plan is built from.** The skill lists four components of an interview plan. Role competencies come first, followed by a question bank, a scorecard and a debrief template.

**Step 4: Check the output.** Claude is instructed to produce a complete interview kit, which has four parts:

1. A panel assignment, which says who interviews for what.
2. A question bank organized by competency.
3. A scoring rubric.
4. A debrief template.

The kit differs slightly from the list of plan components. The panel assignment is named only in the kit, and the competencies appear there as the way the question bank is organized.

**Step 5: Use the debrief template to reach a decision.** The skill defines this template as a structured format in which interviewers share their findings and make a decision.